**What does `credential_limit_exceeded` mean? It came back from `POST /credentials` on a Claude Tag Bundle.**

That Bundle already holds 100 credentials, which is the point where the Claude Tag API stops accepting new ones. Every further add request returns `400` with `credential_limit_exceeded`. The total of 100 covers credentials that people added as well as those created through the API, so your own integration's count may be lower than the Bundle's.

To see everything the Bundle holds, call `GET /credentials` under `https://api.anthropic.com/v1/organizations/claude_tag/bundles/{bundle_id}`, which returns a paginated list. `DELETE /credentials/{credential_id}` removes entries that you no longer need, except read-only ones, which a person deletes in claude.ai. The Claude Tag API is in beta and open to Claude Enterprise organizations only.